# Code review: forwarding mid-task user messages to Claude Sonnet 5.5

**Change under review.** An interactive agent on the Claude API lets people type while Claude Sonnet 5.5 is partway through a multistep turn. The patch concatenates the typed message, a harness reminder and a remaining-token count onto the content of the last `tool_result` block.

**Comment 1: user text inside the tool result (blocking).** Claude Sonnet 5.5 is trained to resist indirect prompt injection, which is malicious instructions arriving through tool results or other material it reads during a task. A real message inside a `tool_result` block is the placement it misjudges most often. It can report that the result contained text posing as the user, then ignore the message or ask for confirmation. Moving the message to a mid-conversation system message directly after the tool result is not a fix, because that position can be misread too.

**Comment 2: required order.** Deliver the input as a user turn:

1. In the user message, place all the `tool_result` blocks first.
2. In that same message, after the final `tool_result`, add a text block with the user's words.
3. After that, send any harness notice as a separate mid-conversation system message.

**Comment 3: the reminder.** The patch mixes the notice with what the user typed. A notice and the user's words should never occupy one block, so follow step 3.

**Comment 4: the token count.** Please remove it. Sessions in which users can type mid-turn shouldn't carry a custom token or budget countdown after tool results. Task budgets, a beta feature, add a comparable countdown and have not been seen to produce this misread. Should it appear anyway with a task budget set, test the session without the budget.